Published model IDs are the only valid way to name a Claude model in a Claude API request. An ID must be used exactly as published, as with `claude-opus-4-8` for Claude Opus 4.8, and it must never be guessed or constructed, because an incorrect ID causes an API error. Where a model has an alias, the alias is preferred. The Models API and the Models Overview page provide the latest information.